To have saved credentials added to the requests of Claude Code cloud sessions that run on your own infrastructure, you run one more component inside your network. That component is the self-hosted Agent Proxy. It is not among the three required parts of self-hosting (a Team and Enterprise public beta), yet running one is the recommended default unless its limits prevent it. Three conditions come with it: request details are sent to Anthropic, Claude Tag is needed, and the proxy is in public beta.